A Claude configuration (a combination of model, effort and thinking) can be dropped in the quick first pass of a latency comparison if its quality falls a set margin below the quality bar, for instance the quality noise plus a few points. That margin is fixed beforehand, as is the subset of eval tasks the quick pass uses. Both are recorded alongside the test that decides whether two versions really differ in time. In a measured latency search they form the fourth decision rule, on what counts as a difference in seconds.